A graduate student named Tomás has a candidate with a strong interface score and no reference to compare it against. He wants control predictions. The `binder-gauntlet` skill, part of Binder Gauntlet in Anthropic's anthropics/life-sciences repository, asks for three structural controls: the binder folded on its own, a control with the sequence shuffled, and the target's natural partner as a positive reference. In the Binder Gauntlet step catalogue, these are extra runs of step 3, complex re-prediction, done over small FASTA files, so unlike the skill's cheap sequence checks they do need a GPU. Tomás should group the controls into a shared batch instead of launching a run for each one. The catalogue's general batching rule gives the reason: loading a model takes longer than scoring one more complex.